Customers of a party supply shop type things like "birthday for twelve kids, dinosaur theme, under $150" into the search box and get nothing useful. The shop's developer has been hand-building bundle pages as a stopgap.

That kind of request suits the shopping agent in Claude for commerce, the open-source blueprint for building commerce agents on Claude. Within a conversation, the shopping agent can search the catalog, compare finalists, and turn a described need into a shortlist and a recommendation. It can also plan a coordinated set of items toward a goal such as a trip, an event, or a room, and fit that plan to a budget. A birthday party is an event with a budget. Once the customer is happy, the agent fills the cart and hands off to your checkout.

The developer forks the reference implementation at https://github.com/anthropics/commerce-agents and implements its backend interface over the shop's services.